# Migration guide: backdrop calls across Claude Code versions

A Claude Code mod (a plugin with JavaScript hooks) can put a backdrop behind the conversation in the Desktop app's Code tab. The way to write that call changed in two versions.

**v2.1.319.** This version removed `$.ui.backdrop`, and `$.theme.set` and `$.theme.clear` took its place. Update older code as follows:

| Old call | Replacement |
| :- | :- |
| `$.ui.backdrop({ id: 'your-backdrop' })` | a `$.theme.set` call with a `backdrop` |
| `$.ui.backdrop(undefined)` | `$.theme.clear()` |

`$.theme.clear()` removes the backdrop of any mod, not just the caller's.

**v2.1.323 or later.** The backdrop is named with `scene`, a name the author chooses for a backdrop that the mod's hook draws, and `overrideColorScheme` sits beside `backdrop`:

```javascript
await $.theme.set({ backdrop: { scene: 'night-sky' }, overrideColorScheme: 'dark' })
```

**From v2.1.319 up to, but not including, v2.1.323.** Write `id` where the newer form has `scene`, and move `overrideColorScheme` inside `backdrop` under the name `colorScheme`:

```javascript
await $.theme.set({ backdrop: { id: 'night-sky', colorScheme: 'dark' } })
```

The rename also applies to the `ui.render` hook that draws the backdrop. On those earlier versions it reads `e.props.id`, and from v2.1.323 it reads `e.props.scene`.

Put the `$.theme.set` call in the mod's `session.start` hook. The backdrop survives neither a reload of the mod nor `--resume`, so that hook is where the mod sets it.